While writing help text for an internal catalog of tools, Adaeze reaches the entry for her camping-gear rental agent, which remembers tent sizes that repeat customers chose. The catalog has a standard HIPAA field for every entry. She wonders if the remembering part might have a different answer from the rest of the agent.

It doesn't. The agent runs on Claude Managed Agents, and its recall comes from memory stores, a beta feature that keeps information across sessions. Managed Agents is not eligible for HIPAA, and that status applies to all of its sub-features, memory stores among them.

Adaeze enters "Not eligible" once for the whole agent. The HIPAA status has no listed exception. Zero data retention (ZDR) differs on that point: memory stores aren't ZDR eligible either, but self-hosted Managed Agents under Legacy ZDR are excepted.